# Worked example: Claude Code on Bedrock and on Vertex

Two developers start Claude Code, Priya on Bedrock and Tomas on Vertex. Both see "Could not load credentials." Claude Code uses the standard provider SDKs, so each of them fixes the error just as they would for any other AWS or GCP CLI tool.

**Priya, on Bedrock.** She checks that AWS recognizes her and looks at her region:

```bash
aws sts get-caller-identity
echo $AWS_REGION
```

The first command works, but `AWS_REGION` is empty. She sets it to a region where her model is enabled, and the credentials error goes away.

**Tomas, on Vertex.** He has never run the Google login on this machine, so he does that and then checks the two variables Vertex needs:

```bash
gcloud auth application-default login
echo $ANTHROPIC_VERTEX_PROJECT_ID
echo $CLOUD_ML_REGION
```

Both variables are set, and his credentials now load.

**A second error.** Every request Tomas sends now returns 403 / "model not available". He is authenticated, but his account lacks access to the model Claude Code is requesting. On Vertex, as on Bedrock, the thing to confirm is that the specific Claude model is enabled in that region or project. While that gets checked, he runs `/model` and selects a model he knows he can use. A colleague on an Enterprise seat who saw the same 403 would instead confirm in the organization's admin settings that the seat is active.

Had the errors continued, either developer could have run `claude doctor` from a normal shell, outside any Claude session, and attached its diagnostic report to a support ticket.